Wanting to be precise, the developer of a Claude-powered fantasy football recap writer named two eval metrics "Stat accuracy (per player, %)" and "Stat accuracy (per team, %)". In the report, both end in an ellipsis and look alike.

The full viewer for the `/claude-api build-eval` layout has a legend of limited width and truncates long names. Each metric's `label`, declared under `metrics` in `.claude/hillclimb/<flow>/_state.json`, should therefore be 14 characters or fewer. "Player stats" has 12 characters and "Team stats" has 10, so both display in full and stay distinct.

The detail that was packed into the names still has a place. Qualifiers, units and definitions go in `metrics.md`, where the developer can state that both values are percentages and explain what counts as a correct statistic.